**Why waiting and retrying helps a stalled claude.ai import**

Giving it a few minutes and then starting the import again covers both states that the Claude CLI binary download can be in. A download still in progress isn't stopped by the wizard's message, and one that failed gets another attempt on the next import run. The binary is the helper program that Claude Desktop on third-party (3P) uses for claude.ai imports. This is the first thing to try when the wizard says "The import can’t start until a one-time download finishes".